`mcp_servers` is the array in `client.beta.agents.create` where an agent in Claude Managed Agents declares its MCP (Model Context Protocol) servers. In this TypeScript beta call, the entry shown has `type: "url"`, a `name` that identifies the server, and the server's `url`. The declaration is part of the agent definition and holds no authentication.

```typescript
const agent = await client.beta.agents.create({
  name: "MCP Agent",
  model: "claude-opus-5-6",
  mcp_servers: [
    { type: "url", name: "my-tools", url: "https://my-mcp-server.example.com/sse" },
  ],
  tools: [{ type: "mcp_toolset", mcp_server_name: "my-tools" }],
});
```